Pi Security's listing in the Claude marketplace makes a two-part claim about integrating the product with Claude: existing workflows get stronger, and new workflows become possible. The listing's wording is "give your workflows superpowers and unlock new ones using our industry-leading context engine." The phrase "industry-leading" is the listing's own description of Pi Security's context engine.